Two friends compare notes over a video call. One is a freelance illustrator in Toronto with no company account, and the other works at a logistics firm in London that has a Claude Team plan. Both want to see tools that other people have built with Claude.

Claude's Explore, launched in beta in December 2026, comes in two forms, and each friend gets a different one. Companies on Team and Enterprise plans have their own company Explore page, where coworkers share artifacts, meaning things made by describing them to Claude, like dashboards. The London employee can use that page by selecting Explore in the sidebar.

A public Explore page also exists, and anyone can browse it, so the illustrator can go to claude.ai/explore. The exception is regional: the public page isn't available in the EU or UK, so the friend in London can't use it.